`Resource belongs to another organization` is the error that stops an Anthropic Terraform provider run after `organization_id` and the credentials are changed to another organization. The provider can't make this check in three cases: when `organization_id` is `unchecked`, for RBAC groups and their members, and for a resource that an earlier version created and nothing has updated since. In those cases Terraform can plan to create the resource again in the new organization.